**When a marketplace can be added only in Code in Claude Desktop on 3P**

Some users of Claude Desktop on third-party (3P) can add a plugin marketplace in **Code** but nowhere else in the app. This happens on devices that are unable to run Claude's virtual machine. On versions earlier than 19.28495.1, it also happens whenever the device doesn't run tasks in that virtual machine, since those versions make running tasks there the requirement for adding a marketplace outside **Code**.